One change may buy quality at extra cost while another makes runs cheaper and faster. In an illustrative Claude eval hill-climb with a baseline test score of 0.62, `effort=medium` in round 2 reached 0.68 at $1.40 per run (0.5× baseline), 310 output tokens (0.6×) and 11.2 s/turn versus 19.8. The round before, a "when-to-search rule", had reached 0.70 at $2.97 per run (1.1×) with 4.2 tool calls (1.4×). No specific model is attached to these numbers; they are the example rows of the `/claude-api hillclimb` status table.